Marco arrives at work expecting comments from his automated overnight code review and finds nothing. He has no idea whether the job crashed, hit a permission wall, or simply found no work.

His review is a Claude Code cloud scheduled task (formerly a routine, currently in research preview), and the CLI can investigate it for him. In Claude Code v2.1.227 or later, the `/schedule` command accepts plain-language questions about a task's run history:

```
/schedule why did my nightly review do nothing this morning?
```

Claude responds by listing the task's recent runs, each with its status and a link that opens the run on the web. It also reads a run's log and explains what happened, covering tool errors, permission denials and the final result. If Marco's CLI is older than v2.1.227, he needs to update it before asking about run history this way.